Changing a tool's definition while keeping its name is a problem for Claude API conversations on Claude Fable 5.1 and other preserved-thinking models, because the set of `tools` is part of what each `thinking` block's `signature` records. Such a change lacks a natural append-only form unless the integration can define the tool inside a message. That capability is in beta, and the beta's name is `inline-tools-2026-09-15`.